**Platforms for Claude Sheets**

Claude Sheets is available on four platforms: web, desktop, Claude for iOS, and Claude for Android. It isn't available in Claude Code. The product is a spreadsheet built into Claude, in beta on Pro, Max, Ultra, Team, and Enterprise plans. Team plans have it on by default, while Enterprise plans have it off by default until it's turned on in Organization settings > Artifacts.